Oz, Warp's platform for orchestrating coding agents in the cloud, lets teammates jump into an active session to see what an agent is doing and steer it, provided they have the right permissions. Hosting is flexible. Customers can self-host the platform, run it on Warp's infrastructure, or mix both approaches.